**Money and permissions during an incident: a timeline for Claude Enterprise**

An incident responder in a Claude Enterprise organization can be held back by a spend cap or by limited access. Different mechanisms control the two, so an incident workflow treats them as separate changes, each with its own undo step.

| Moment | Spend | Access |
| --- | --- | --- |
| Before any incident | Nothing to change | Create an incident-responders group whose custom role grants the broader access |
| Incident opens | Record the cap, then raise it with the Spend Limits API | Add the member to the group, if broader access is needed |
| Incident marked closed | Restore the recorded cap, or delete the override if there was none | Remove the member from the group |

The opening row should not run on request alone. Tie it to the incident management system, for instance by insisting on a live incident ID that lists the member as assigned.

Group membership is one call in the Python SDK's beta namespace. The group ID goes first as a positional argument, and the member follows as `user_id`:

```python
client = anthropic.Anthropic()

member = client.beta.organization.rbac_groups.members.add(
    "rbac_group_01UvWxYzAbCdEfGhIjKlMn", user_id="user_01AbCdEfGh"
)
print(member.user_id, member.rbac_group_id)
```

The result reports both `user_id` and `rbac_group_id`, identifying who joined which RBAC group.

The closing row starts when the incident system marks the incident closed. On the spend side, a member who had no override beforehand loses the temporary one through `DELETE /v1/organizations/spend_limits/{spend_limit_id}`, and any other member gets the recorded limit back. On the access side, `DELETE /v1/organizations/rbac_groups/{rbac_group_id}/members/{user_id}` takes the member out of the group. Spend limit writes and deletes need an Enterprise Admin API key with the `write:spend_limits` scope.